The `org:admin` scope on an access token lets a Claude Console organization authenticate to the Usage and Cost Analytics API, the beta Claude Platform API for historical token usage and cost. Such a token is one example of an Admin API credential. A Console Admin API key is another, and the API accepts either from a Console organization. The credential depends on organization type, so Claude Enterprise organizations send a `read:analytics` key rather than these.